**Relativity (Claude marketplace plugin)**

Relativity is a plugin listed in the Claude marketplace at claude.com/marketplace/plugins/relativity. Its listing describes four kinds of work that it supports in RelativityOne: standing up matters, managing workspaces, governing access and analyzing usage. A user adds it by choosing "Add to Claude" on the listing page. The plugin's tagline reads "Organize Data. Discover the Truth. Act on It."